**Reading the advisor's guidance in your application**

A developer who wants to see what the advisor model told the executor model should choose `claude-opus-4-8` as the advisor in the Claude API's beta advisor tool. Choosing `claude-opus-5-6` instead produces encrypted advice, legible to the executor that performs the task but not to the calling application. Under either choice, the guidance is delivered within the response's `content`, in a block named `advisor_tool_result`.